`session.status` and `session.usage` are attributes of a Claude Managed Agents (beta) session object in the Python SDK. The first reports the session's state, and the second reports its usage. To read them for an existing session, fetch the object with `client.beta.sessions.retrieve`, passing the ID as `session_id`. One call returns both values.

```python
session = client.beta.sessions.retrieve(session_id="sesn_011CZxAbc123Def456")
print(session.status, session.usage)
```